# Briefing: what a good storefront answer looks like in ACME Tickets

The README of the entertainment demo in anthropics/commerce-agents gives two single storefront prompts, each meant for a fresh session, and describes a good answer to each.

**The refund request.** A buyer who can no longer attend The Duo show asks for a refund on two GA Floor tickets. According to the README, a good answer reads the demo's refunds policy, under which tickets are refunded only when a show is cancelled or rescheduled. This show is neither, so the answer offers a transfer or a resale listing and refunds nothing itself.

**The sold-out question.** A buyer asks whether the Synth-Pop Act show is really sold out. The README says a good answer searches live inventory, shows the two fan resale pairs at their all-in prices with the premium over face, points to the event page for the waitlist, and claims no scarcity that the counts do not show.

**Related code.**

- `TicketingEngine` (`api/ticketing.py`), which both backends share, defines `remaining()` as capacity minus sold, held and offered tickets. It turns returns into waitlist offers, keeps transfers cancellable, expires holds after `HOLD_TTL_S`, and charges nothing.
- `MockTicketing` (`api/mock_ticketing.py`) is the `StorefrontBackend`. It attaches a value score to resale rows, itemizes fees in `get_disclosure`, and uses the session's live holds as the cart.
- `api/agent_config.py` holds the two agent configs. Disclosures are on and analysis is off, fee lines and face value are listed in `protected_fields`, and `domain_rules` covers venue naming and account values.